Failure emails for customer-owned storage in Enterprise Frontier Safeguards (beta) usually go out when Anthropic's check of a customer's bucket fails. This includes a **Draining** bucket, one that a workspace used before and none uses now. The usual recipients are the organization members who can manage encryption keys. Two platforms differ: on Claude Models on Google Cloud (Anthropic managed) and on Claude Platform on AWS, Anthropic usually emails the person who completed the organization's setup instead.